# Worked example: finding the minimum TypeScript Agent SDK version

A team bundles the TypeScript Agent SDK together with its own dependencies and wants to know the oldest release that meets its needs. It lists each requirement and takes the highest version.

**Requirement 1: a feature that needs Claude Code v2.1.191.** The SDK bundles a Claude Code binary, and the SDK version tracks that binary's version. A Claude Code requirement translates to the SDK release with the same patch number or later. SDK v0.3.191 bundles Claude Code v2.1.191, so the floor starts at v0.3.191.

**Requirement 2: bundling.** An application that bundles the SDK should import from `@anthropic-ai/claude-agent-sdk/core` rather than the package root. That entry requires v0.3.282 or later, which raises the floor. Its types also require TypeScript 5.0 or later.

**Requirement 3: `query()`, `tool()` and `createSdkMcpServer()`.** The `/core` entry exports these in the same form as the root, along with `startup()`, `resolveSettings()` and `matchDeniedModels()`. It also provides the functions that rename, tag, archive and delete sessions, the `AbortError` class, the runtime constants and every type. The floor stays at v0.3.282.

**Requirement 4: `getSessionInfo()`.** Importing it from `/core` takes v0.3.326 or later.

**Result.** The team needs SDK v0.3.326 or later and TypeScript 5.0 or later. That release also covers the alpha `prewarm()` function, which `/core` exports from v0.3.314. It does not cover the alpha functions for session forks, Remote Control and usage stats; adopting those from `/core` would move the floor to v0.3.354.